Once Claude has asked for a forecast, does a stargazing planner still need to describe its weather function in the next request? Its developer was about to trim that description from the follow-up.

In a Claude Messages API tool loop, the second request repeats everything from the first and then adds to the conversation. Anthropic's worked example keeps three top-level fields identical across both requests: `"model": "claude-opus-5-6"`, `"max_tokens": 4096`, and the `tools` array that defines `get_weather`.

The one field that differs is `messages`. It starts with a single entry, the user's question. In the follow-up it has three: the question, the `assistant` message holding the first response's content, and the `user` message holding the tool's result. The planner can keep `model`, `max_tokens` and `tools` in one shared structure and extend only `messages` between calls.